**What Claude reads when a hook fails after the tool ran**

A tool that has finished running can't be blocked, so a failure in a callback that comes afterward leaves the original output visible to Claude. With `onFailure: "block"` on the matcher (TypeScript Claude Agent SDK from v0.3.317; `on_failure="block"` in Python from v0.2.177), the failure is also passed to Claude as feedback. If the callback timed out, that feedback is absent and Claude reads the original output alone. This behavior belongs to the `PostToolUse` event.